**`MyMCP extends McpAgent`**

`MyMCP` is the example class at the centre of the Cloudflare Workers MCP (Model Context Protocol) scaffold in Anthropic's `build-mcp-server` skill. It extends `McpAgent`, Cloudflare's wrapper, imported from `agents/mcp`. Its `server` property is set to a new `McpServer`, imported from `@modelcontextprotocol/sdk/server/mcp.js`. Tools are registered with `this.server.registerTool()` inside `async init()`.

```typescript
import { McpServer } from "@modelcontextprotocol/sdk/server/mcp.js";
import { McpAgent } from "agents/mcp";

export class MyMCP extends McpAgent {
  server = new McpServer(
    { name: "my-service", version: "0.1.0" },
    { instructions: "Prefer search_items before get_item — IDs aren't guessable." },
  );

  async init() {
    // this.server.registerTool(...) calls go here
  }
}
```